In Anthropic's Claude for Manufacturing plugin, the `rfq-to-quote` skill treats a customer's answer as new source material. It re-enters at step 2, the extraction into the intake form, and not at step 5, the provisional bid/no-bid. The answer is extracted with its own source reference, the gaps register shrinks, and step 5 re-scores. The existing inquiry is revised; no new one is opened. Answers are matched to questions by the numbers in the saved `open_questions`. If the inquiry came from the Open work page, the reply's first line says so.